An insurance company's integration developer has a working prompt-measuring job on Amazon Bedrock, where the request body says `"model": "anthropic.claude-opus-5-5"`. He is copying the job to Microsoft Foundry and Google Cloud and wonders whether that string travels with it.

The `anthropic.` prefix belongs to the Bedrock request. In Anthropic's examples of the Token Count API, which counts the input tokens in a Message without creating it, the model ID for Claude Opus 5.5 is written this way:

- Amazon Bedrock: `anthropic.claude-opus-5-5`
- Google Cloud (Anthropic managed): `claude-opus-5-5`
- Google Cloud (Google managed): `claude-opus-5-5`
- Microsoft Foundry: `claude-opus-5-5`

On each of these platforms the ID goes in the `model` field of the JSON body. He removes the prefix in the three new configurations and leaves the Bedrock one unchanged.